Every release, Sofia, a QA analyst, reads a hundred chatbot replies beside a sheet of approved answers and ticks each one by hand. It takes her most of a day.

The end-to-end evaluation in the Claude Cookbook guide on retrieval augmented generation (July 2, 2024, Python) gives that comparison to a judge model. The judge compares each Generated Answer, the system's reply, with a Correct Answer, the reference. In the recorded run the judge was Claude 3.5 Sonnet and Claude 3 Haiku generated the answers. Each verdict came back as XML in this form:

```xml
<content>
<explanation>The Generated Answer is correct. ...</explanation>
<is_correct>true</is_correct>
</content>
```

The `<is_correct>` element holds `true` or `false`, and `<explanation>` gives the reasoning. Sofia can count the verdicts for an accuracy figure and read the explanations for failed items. A full run takes a while and may hit rate limits depending on her usage tier.